**Are "late" and "final" the same thing?**

*Reading about async tools on the Claude Messages API, I've been treating "late result" and "final result" as synonyms. Am I missing a distinction?*

You are: the terms belong to two separate pairs. One pair describes when a result is sent. The first result is in the `user` message right after the call, and a late result is any later one for that call. The other pair describes whether the call ends. A running result has `status: "running"` and keeps the call open, while a final result is any other `tool_result` block and closes it.

The pairs combine. An async call begins with a first result that is running. A late result can be final, carrying the outcome, or running, which is called a progress update. Async tools work on Claude Opus 4.8 and newer models.